A nurse educator rewrites a slide for her workshop, then copies it to make a fresh one and finds her new wording repeated. Later a slide she had just written disappears during cleanup.

Both problems come from the order of work. The pptx skill in Anthropic's anthropics/skills repository says to do all structural work, meaning adding, deleting and reordering slides, before editing any slide's content.

Two scripts explain why. `add_slide.py` copies a slide file verbatim, so duplicating after an edit clones the edited content. `clean.py` deletes any slide missing from `<p:sldIdLst>`, the slide list in `ppt/presentation.xml`, and that includes a slide that was just written.

For her workshop deck, the sequence is to duplicate the slides she needs, settle the final list and order in `<p:sldIdLst>`, run `clean.py`, and only then change the text in each `ppt/slides/slideN.xml`.